A researcher studying two-person interviews in American English is preparing a transcription job. Before sending it, he wants to see which options a working request sets and what values they take.

The partner-built Zoom plugin for Claude, published in the GitHub repository anthropics/knowledge-work-plugins, shows this in its Zoom Scribe batch submit example. Options live in the config object, one of the four objects in the JSON body posted to `https://api.zoom.us/v2/aiservices/scribe/jobs`, alongside input, output and notifications. The example sets three values:

```json
"config": {
  "language": "en-US",
  "word_time_offsets": true,
  "channel_separation": true
}
```

The language is given as the string `"en-US"`, while `word_time_offsets` and `channel_separation` are both booleans set to `true`. He can start from this block when he writes his own request.